Keiko, a freelance security consultant, is reviewing a friend's setup in which Claude Code answers texts on a Mac. Her first worry is obvious to her: what if someone sends a cleverly worded message telling the assistant to add their own number to the approved list?

The iMessage plugin for Claude Code is designed against this. Changes to access control, which the plugin's listing calls access control mutations, can only happen through direct terminal invocation and never from incoming messages. The listing says this design prevents prompt-injection attacks, in which instructions planted in a message try to steer the assistant. To allowlist a contact, the Mac's owner invokes the command directly in the terminal, for example:

```
/imessage:access allow +15551234567
```

A text that asks for the same change cannot make it, whoever sends it and however it is phrased.